# Decision guide: can I post this AI-generated content in MCP project spaces?

Disclosure makes AI-assisted code acceptable in the Model Context Protocol (MCP) project, but it does not make everything acceptable. The AI Contribution Policy prohibits four uses whether or not you disclose them. Work through these questions before posting.

**Is it a message for the contributor Discord server?** If AI generated it, do not post it. The server hosts some of the project's most productive human-to-human discussions and has zero tolerance for AI-generated messages. A label saying that AI wrote the message changes nothing.

**Is it a comment or reply on a public issue, pull request or discussion?** AI-generated comments and replies are prohibited. The project wants good, high-signal feedback, not someone pointing an agent at a pull request and asking for a response. Drive-by AI-generated comments are deleted, and their posters are banned.

**Is it an image, audio clip, video or other media?** AI-generated multimedia is prohibited. The ban includes those three kinds but is not limited to them.

**Is it a new issue?** An overly verbose AI-generated issue that no human has edited is the fourth prohibited use.

## What a violation can cost

Any of the four can result in a ban from the `modelcontextprotocol` organization and its community spaces, up to and including a permanent one.

## The reasoning behind the list

These prohibitions are about taking part in conversations. The project does not want AI use in direct human-to-human communication, so when the thing you are about to post is your side of an exchange with other people, write it yourself.